A construction-scheduling vendor's customer owns the KMS key for its Amazon S3 bucket and balks at seeing `kms:Decrypt` granted to Anthropic's roles, fearing direct decrypt calls against the key. In the Terraform setup file for Enterprise Frontier Safeguards (EFS) on Claude Platform, that grant is tied to S3. The verify role (for "Test setup" and later checks), the transcripts role and the review role each carry the same statement:

```hcl
{
  Sid       = "EncryptAndDecryptThroughS3"
  Effect    = "Allow"
  Action    = ["kms:GenerateDataKey", "kms:Decrypt"]
  Resource  = aws_kms_key.retention.arn
  Condition = { StringEquals = { "kms:ViaService" = local.s3_via_service } }
},
```

The resource is the bucket's own key, and the `kms:ViaService` condition makes `kms:GenerateDataKey` and `kms:Decrypt` usable only through S3. The vendor can point the customer to that condition in all three role policies.